Only Ingrid knows how the community theatre's volunteer rota gets built, and she is moving away in the spring. The general manager wants to know whether Anthropic's Operations plugin has something suited to this. Its process-doc skill, run as `/process-doc`, is meant for four situations, and the theatre's problem matches two of them. The first is formalizing a process that lives in someone's head, as the rota does. The second is building a RACI, a table of who is Responsible, Accountable, Consulted and Informed, to clarify who owns what. The third is writing a standard operating procedure (SOP) for a handoff or audit, which covers Ingrid passing the work to a successor. The fourth is capturing the exceptions and edge cases of how work actually gets done.